Fine print under the previews in an online sheet-music shop makes an agent on `claude-opus-5-5` magnify part of the page. The developer added arithmetic that treats the next click as a position inside the magnified picture, and those clicks now miss.

The arithmetic should go. In the browser use tool (`browser_toolset_20260801`), coordinates live in one frame: the pixel space of a full-viewport `screenshot`. The origin is the top-left corner of the rendered page, with no desktop or browser window frame counted around it.

The `zoom` member doesn't create a new frame. The `region` that Claude asks to enlarge is given in full-viewport pixels, and so is every coordinate Claude emits after viewing the enlarged image. A click at `x` 640, `y` 360 following a zoom therefore refers to the same point on the page as it would have without the zoom.